**Q: Got a prompt I can paste into Claude Cowork for quarterly engineering reviews?**

This one works, with or without the Human Resources plugin:

```
I'm writing quarterly reviews for my reports. For each engineer in my team list, draft the review in our framework with evidence linked for every claim, drawing on their work this quarter and their last review's growth areas. Flag where I need to add my own judgment; do not write the rating.
```

Before running it, point Cowork at a working folder that holds your career framework, review template, last cycle's reviews and team roster. The prompt refers to your team list, framework and previous reviews, and Cowork writes one draft per report back to that folder.